Updates sent to `POST /v1/organizations/workspaces/{workspace_id}/rate_limits/{rate_limit_id}` are subject to two separate delays in Claude's Rate Limits API (Admin API; not offered on Claude Platform on AWS). One affects reads: a list request issued immediately afterward may not reflect the change, although the update's own response does. The other affects enforcement: the change takes effect within about an hour, and the earlier values keep limiting the workspace's requests until it does.